An agent toolset, in Claude Managed Agents, means the agent's built-in tools. With the Amazon Bedrock beta, those tools execute inside a sandbox that has two possible homes: the developer's own AWS account or the developer's own machine. The sandbox is selected session by session, at the time each session is created.